**Phase 3 (Validate) of the On-Call Kit**

Validate, in Anthropic's On-Call Kit (anthropics/oncall-kit), replays 5–10 held-out past incidents against the drafted playbooks. These holdouts are reserved during the earlier Mine phase and never used for drafting, so the test is blind. Each replay is graded ✅, ⚠️, ❌ or 🚫 in a fresh context, and the output is a grading table. Passing the gate requires at least 70% ✅+⚠️ and zero 🚫, the grade for harmful answers; otherwise setup returns to Mine.